No manual exporting of environment variables is needed when Claude Code is connected to Google Cloud's Agent Platform (formerly Vertex AI) through the guided sign-in, since the resulting configuration lands in the `env` block of the user settings file. Along the way the user supplies a project and a region, Claude Code verifies the Claude models that the project can invoke, and the user may pin them. The feature that runs this sequence is Claude Code's Agent Platform login wizard.